The `tool_call` event in Inference hooks (Claude Enterprise) sends Claude's tool calls to the organization's AI security server before they run, when **Validate tool calls** is on. It might leave out some of claude.ai's own tools, such as those that list, search for or suggest connectors, plugins or skills; suggest starting research or turning on web search; search for other tools; switch to a larger model; end the chat; give the user's local time; or read the user's past chats and saved memory. Those calls and results stay in the conversation, so its next `prompt` event, if any, includes them.